An architecture firm wants staff to hand floor-plan documents to an agent and let it work on them in a sandbox. The firm runs a self-hosted Claude Managed Agents server on Kubernetes, and the first upload attempt fails.

Uploads go through the Files API, which is off after installation. No file can be uploaded until it is set up on the server. On Kubernetes there is a further step: sandboxes get files only after the firm also turns on copying.

Two limits remain after setup. Clients can't download uploads, so the firm's app should keep its own copy of any plan that it wants to show again. Workers that the firm starts itself don't get files either, which rules them out for sessions that rely on uploaded plans.